To stop monthly spending at an amount lower than your usage tier's cap, a Claude Platform on AWS user with the Admin role opens `platform.claude.com/spending/spend-limits` in the Claude Console. The amount is in US dollars, measured at list prices. It can cover the whole organization, under **Organization limit**, or one workspace selected under **Workspace limits**. Either way, the **Set limit** or **Adjust limit** control sits next to **Monthly spend limit**, and the result is called a spend limit.